Grace put a rule in her personal settings file at the top of the repository to block vendored code. It behaves as expected when she starts Claude at the root. When she starts in `packages/api/`, she can't tell which part of the tree the rule refers to.

Her rule is a Claude Code `Read` deny rule, an entry in `permissions.deny` that stops Claude from opening files, written as `Read(./**/vendor/**/*)`. A relative pattern like that anchors at the session's current working directory, not at the repository root, even when it is stored in the root `.claude/settings.local.json`. Started from `packages/api/`, it anchors there.

Anyone who starts sessions from subdirectories should write the rules in that file as `//`-absolute paths, substituting the real repository location:

```json
{
  "permissions": {
    "deny": [
      "Read(//absolute/path/to/repo/**/vendor/**/*)"
    ]
  }
}
```